Code that adds `strict: true` to every entry in a Claude API tools list runs into trouble once computer use or browser use is included. Those toolset entries don't accept the setting, and the request is rejected if either one has it. Such code needs to skip `computer_toolset_20260801` and `browser_toolset_20260801` when it enables strict tool use, the feature that holds tool inputs to their JSON Schema.